In the push-based model of Claude ticket routing, events travel from the support ticket system to your code. The ticket system, with Zendesk as one example, sends a webhook event to your routing service, and that event is the trigger. The routing service then does two things: it classifies the intent of the ticket, using Claude, and it routes the ticket. Receiving the webhook events requires you to expose a public endpoint.